**A request condition you can read but not write in Claude Tag**

Code that manages a Claude Tag Bundle's allow and block entries may come across a Common Expression Language (CEL) string that adds a condition on the request. It can be read from responses, but the Claude Tag API (beta, Claude Enterprise organizations only) offers no way to set it. The field is `match.condition`, named `request_match.condition` in Rust and `Match.Condition` in Go and C#. Entries without one return `null`: test for `""` in Go, `Optional.empty()` in Java, `nil` in Ruby, and `None` in Rust or Python.